**Q: My Suggested task card in Claude Desktop only shows "Send to cloud". No way to run it in this session?**

There is: click the caret beside that button. The **Suggested task** card belongs to the earlier layout of the Code tab, the one where a new session shows the environment above the prompt box. The card has one main button, with a label such as **Send to cloud** or **Start with worktree**, and clicking it runs the work where the label says. The caret next to it lists the other choices, including **Do it here**, which handles the suggested work in your current session.